A pricing analyst remembers a remark about supplier margins but cannot recall where it came from. It may have been on a call he held himself, or in a transcript he read from a wider collection. He would like to check both places from Claude.

The GLG plugin for Claude has a set of tools for each. Four tools concern the user's own calls: My Calls, Search My Calls, Get Call Transcript and Download Call Transcript. Four others concern the library: Search Library, Library Transcript, Download Library Transcript and Library Event Details. Each set includes a search tool, a transcript tool and a download tool, so Search My Calls and Search Library are the two matching starting points for his question. All eight are among the 13 tools on GLG's Claude marketplace listing.